**Reference notes: the agent allowlist in the Managed Agents MCP server**

*Subject.* The TypeScript MCP server for Claude Managed Agents, a quickstart at `managed-agents/mcp-server-typescript` in anthropics/claude-quickstarts, can be restricted to named agents through the `ALLOWED_AGENT_IDS` setting. With no allowlist, a caller reaches every agent and session in the workspace.

*Format.* The value is a comma-separated list of `agent_…` IDs.

*Validation.* A typo or a stray space-separated value produces `ALLOWED_AGENT_IDS has an entry that is not an agent ID`, and the server stops. It stops on purpose, so that a typo can't pass for a working allowlist.

*Refusals.* A tool that answers "not available through this server" was given an agent that isn't on the list, or a session whose agent isn't on it. An ID that doesn't exist gets the identical message, so the wording alone does not show whether the ID was mistyped or merely unlisted.

*Listing sessions.* No tool wraps `sessions.list`, since that endpoint would enumerate all sessions in the workspace. The quickstart sets a condition for anyone who adds it: apply the allowlist filter that `listAgents` uses.

*New tools.* Wrapping a further Managed Agents endpoint means writing a function in `src/managed-agents.ts` and registering it in `src/tools.ts` together with its scope. The allowlist check lives in `src/scope.ts`, and `src/tools.ts` runs it from the scope each tool declares. A tool whose scope doesn't match its schema throws when the server starts.